**Does a "Moderate" latency rating translate to a number of seconds? That's the label on Claude Fable 5.2.**

There's no fixed time behind it. Comparative latency ranks a model relative to the rest of the current lineup. Claude Fable 5.2 and Claude Opus 5.6 are both rated Moderate. Claude Sonnet 5.6 is rated Fast and costs $2 input / $10 output per million tokens. Claude Haiku 5.5 is rated Fastest, with prices from $0.10 / $0.50 per million tokens.

So the label tells you that Fable 5.2 and Opus 5.6 are slower than Sonnet 5.6 and Haiku 5.5. How long a given request really takes depends on the length of the prompt, the length of the output, and the thinking effort.